**Q: I have plenty of Managed Agents sessions from the Console, but the assistant-ui quickstart's sidebar is blank. I'm guessing it filters them on purpose?**

Your guess is right, and the behavior is intended. The sidebar in this anthropics/claude-quickstarts app shows only sessions tagged `metadata.quickstart="assistant-ui"`. Sessions made in the Console or by another quickstart don't carry that tag, so `ownedSession()` filters them out.

`ownedSession()` lives in `lib/owned-session.ts` and guards every route that touches a session. The check exists because the server's Anthropic credentials can see every session in the workspace, including those of other agents. An empty sidebar alongside existing untagged sessions therefore needs no fix.